**Browser config override objects in the Claude Messages API**

`BrowserMiddleClickConfig`, `BrowserMouseMoveConfig`, `BrowserNavigateConfig`, `BrowserNewTabConfig`, `BrowserReadConsoleConfig` and `BrowserReadNetworkConfig` are object types defined by the Claude Messages API. Each holds the config overrides for a single tool in the browser toolset. They are six among the toolset's per-tool config objects, not the whole set. The list below gives the tool that each object applies to:

```
BrowserMiddleClickConfig   middle_click
BrowserMouseMoveConfig     mouse_move
BrowserNavigateConfig      navigate
BrowserNewTabConfig        new_tab
BrowserReadConsoleConfig   read_console
BrowserReadNetworkConfig   read_network
```